**Troubleshooting: the Claude prompt got edited, but cost per case did not fall**

*Symptom.* You changed the prompt of a Claude API application to save money, reran the eval, and cost stayed flat.

*Cause 1: you removed inert text.* Length is a weak driver of cost when the prompt is cached. What the prompt makes the model do is the strong driver; one measured breakdown attributed roughly a third of per-case cost to one more tool round. Shortening cached paragraphs that trigger no actions recovers very little.

*Cause 2: a miscount made the deleted instruction look busy.* If you searched transcripts for an instruction's marker and found many hits, check whether those hits were the prompt's own wording. The prompt's occurrences have to be subtracted from the total, or fixed text passes for model engagement.

*Cause 3: the costly lines are still there.* Search for instructions that set off redundant work. In measurements, the phrases "verify twice" and "be maximally thorough" jointly accounted for about twice the cost of all other cost-adding patterns put together, so this audit should precede any word cutting.

*Cause 4: the fix consumed its own saving.* A directive added to reduce cost is sent with every request, so its tokens are billed every time. One measured directive of 650 characters changed behavior precisely as predicted and still only broke even, because its per-request token mass cancelled the gain. Price the added tokens at the real cache-adjusted rate and require the edit to come out ahead after that charge.

*First check in every case.* The claim that inert text is cheap depends on a working cache. Confirm that `cache_read_input_tokens` is nonzero in responses before drawing conclusions.